**`Refusing to apply edits to <path>: a hook is configured for file edits in this session`**

This Artifact tool result in Claude Code means a one-step update was turned down. A one-step update is a small change to an artifact's file that Claude includes in the publish itself. Claude Code disallows these updates while the session has a `PreToolUse` hook or a mod on `Edit` or `Write`. Nothing gets published, and the file keeps its contents.

```text
Refusing to apply edits to <path>: a hook is configured for file edits in this session, so a publish can't apply edits here. Edit the file, then publish it without edits. Nothing was published.
```